**What fields should my parser expect when it retrieves a Message Batch from the Claude API?**

The example 200 response for `GET /v1/messages/batches/{message_batch_id}`, a `BetaMessageBatch` object, has ten top-level fields: `id`, `archived_at`, `cancel_initiated_at`, `created_at`, `ended_at`, `expires_at`, `processing_status`, `request_counts`, `results_url` and `type`. The value of `type` is `"message_batch"`.

```json
{
  "id": "msgbatch_013Zva2CMHLNnXjNJJKqJ2EF",
  "archived_at": "2024-08-20T18:37:24.100435Z",
  "cancel_initiated_at": "2024-08-20T18:37:24.100435Z",
  "created_at": "2024-08-20T18:37:24.100435Z",
  "ended_at": "2024-08-20T18:37:24.100435Z",
  "expires_at": "2024-08-20T18:37:24.100435Z",
  "processing_status": "in_progress",
  "request_counts": {
    "canceled": 10,
    "errored": 30,
    "expired": 10,
    "processing": 100,
    "succeeded": 50
  },
  "results_url": "https://api.anthropic.com/v1/messages/batches/msgbatch_013Zva2CMHLNnXjNJJKqJ2EF/results",
  "type": "message_batch"
}
```

Five of the fields end in `_at` and hold timestamp strings in this example, while `request_counts` is a nested object of numbers. The batch's results are absent from this object and are reached through `results_url`.